**Q: We signed a separate zero data retention addendum with Anthropic for our customers. I've created the new workspaces in the Claude Console for Covered Models. Can I start sending traffic now?**

Hold off and ask your Anthropic account team first. Two kinds of organizations setting up zero data retention (ZDR) for customers on Covered Models should talk to their account team before sending traffic through a new workspace: those that signed a separate ZDR addendum for their customers, as you did, and those that don't have Legacy ZDR. The rule that new workspaces follow the organization's ZDR setting is stated for organizations that have Legacy ZDR.